**Why does the Anthropic SDK expect a refresh token in my sandbox?**

*My `user_oauth` profile for a Linked billing customer has `client_id` filled in. The credentials file holds just the access token.*

The `client_id` is the cause. When a `user_oauth` profile has one, the Anthropic SDK expects a refresh token in the file and refreshes the token itself. That conflicts with the sandbox rules for Linked billing, part of the Claude Platform OAuth beta: a sandbox gets only the access token, and your back end does the refreshing. Remove the field so that `configs/customer.json` reads:

```json
{
  "version": "1.0",
  "authentication": {
    "type": "user_oauth"
  }
}
```

Don't solve it by adding the refresh token to the sandbox.